`forceHotReloadPrompt`, an option of Claude Code's `sec-default` plugin, asks before mods in a session's dev-mods folder turn on. In default, acceptEdits and plan modes a person should expect two questions: the engine's about the folder first, then the plugin's, which names the organization. In bypass, and in auto while its classifier runs, the plugin's question is the only one. `Turn them on` loads the folder's mods for that session and `Not now` refuses them. Because the answer stands for the process, reloads after each edit do not ask again.